**Token counting and zero data retention: yes or no?**

*One-word answer preferred.*

One word would leave out the condition. Token counting on Claude Platform, which estimates how many input tokens a message holds before you send it, has the zero data retention (ZDR) status Eligible, and restrictions apply to Covered Models. The accurate short form is "eligible, with restrictions for Covered Models."

In practice, check whether the model you pass in the counting request is a Covered Model before treating the call as unrestricted under ZDR. The status describes the `/v1/messages/count_tokens` endpoint. That endpoint's HIPAA status is listed separately, as Eligible.